**`answer-project-key.ps1`: a PowerShell Elicitation hook**

`answer-project-key.ps1` is an example PowerShell script for a Claude Code Elicitation hook on Windows, run when an MCP server requests user input. It parses the request from stdin, collects the field names from `requested_schema`, and outputs an `accept` with `DOCS` when `project_key` is the only field. Otherwise it prints nothing and the dialog appears.

```powershell
$request = [Console]::In.ReadToEnd() | ConvertFrom-Json
$fields = @($request.requested_schema.properties.PSObject.Properties.Name)

if ($fields.Count -eq 1 -and $fields[0] -eq 'project_key') {
  @{
    hookSpecificOutput = @{
      hookEventName = "Elicitation"
      action = "accept"
      content = @{ project_key = "DOCS" }
    }
  } | ConvertTo-Json -Depth 3
}
```